Setting up tools for a small marketing team, an operations lead finds a Claude plugin that makes Claude wait for confirmation before acting in Bolta. He wonders whether it is meant to stand alone or to be paired with something else.

The listing for "Bolta for Social Media checks" in the Claude plugin marketplace answers in one sentence: "Install next to bolta." The plugin is meant to sit alongside bolta. What it contains is a skill named bolta-checks, which tells Claude to ask the user before any Bolta action that is public, approved, turned down or final. Following the listing, the operations lead has bolta installed and adds "Bolta for Social Media checks" beside it, using the "Add to Claude" link on the plugin's page on claude.com.